Running it is the only way to learn what a bigger Claude model or a higher effort level costs per task on a given Claude API workload. That sets these two options apart from other paid levers (latency changes that cost more), which can be priced without a trial. In the measured search, the cost observed in an actual run decides their fate, and that run is the quick first pass of the sweep over model, effort and thinking.